Two separate time spans close the Synopsis of a protocol written to the NIH/FDA template. One measures how long a single participant needs to finish every visit, and it is called Participant Duration. The other starts when enrollment opens, ends when data analyses are complete, and is estimated in months under the name Study Duration. Both definitions come from the template that Anthropic includes with its clinical-trial-protocol skill.